**Scenario: one default model for Amazon Bedrock and Microsoft Foundry on Azure**

A software vendor ships a support assistant to some customers through Amazon Bedrock (not bedrock-runtime) and to others through Microsoft Foundry (hosted on Azure). The vendor wants a single default Claude model that has preserved thinking in both places. That feature determines which thinking blocks, Claude's reasoning from earlier turns, the model can use when they are sent back.

Both targets belong to the three platforms with a reduced list. Each names four models for the Messages API, and the third reduced platform, Claude Platform on AWS, names seven.

| Model | Amazon Bedrock | Microsoft Foundry (hosted on Azure) |
| --- | --- | --- |
| Claude Opus 5.5 | Listed | Listed |
| Claude Sonnet 5.5 | Listed | Listed |
| Claude Haiku 5.5 | Listed | Listed |
| Claude Fable 5.1 | Listed | Not listed |
| Claude Sonnet 5.6 | Not listed | Listed |

Three candidates remain, and the vendor picks Claude Sonnet 5.5. Claude Fable 5.1 would suit only the Bedrock customers, and Claude Sonnet 5.6 only the Azure customers.

The choice of model and platform is the whole configuration. Preserved thinking is limited to select models, but for those models it is always on in the Messages API, as it is in Managed Agents, so the vendor adds nothing to enable it.

One more case needs planning: a customer imports histories whose thinking blocks another account generated. Should that account no longer be in good standing, the API can discard its blocks on requests to Claude Sonnet 5.5. Such a request completes, and the reply is written without the discarded reasoning.